**Are Claude Managed Agents one-shot? I figured each session used up its agent, so I'd need a fresh one per conversation.**

No. An agent is persistent, reusable and versioned. Create it once with `agents.create`, save the ID that comes back, and pass that ID to every later `sessions.create`. In production the create call belongs in setup and never in the request path.

With the TypeScript SDK, where these methods are under `client.beta`, the code that runs per conversation only needs the saved values:

```typescript
// storedAgentId and storedEnvironmentId were saved during setup
const session = await client.beta.sessions.create({
  agent: storedAgentId,
  environment_id: storedEnvironmentId,
  async_tools: { type: "enabled" },
});
```

Each new conversation gets a new session, while the agent ID stays the same.